To show what replied and which request failed, Claude Code v2.1.234 and later add details after `intercepting the request`, where older versions ended the `API returned an empty or malformed response` message. One sentence names the failed streaming request's id and the failure behind the retry; for a stream that had opened, it counts the events received and, when there were some, the length of the silence. The body's kind (`empty body`, `body is an HTML page`), byte size, content type, presence of an Anthropic request id, servers such as `cloudflare` or `nginx`, and headers such as `via` or `cf-ray` appear in the `Response:` clause.